Developers building with tools on the Claude API received a restriction and an expansion within one month. Anyone who wanted Claude held to a maximum of one tool could, from October 3, 2024, put `disable_parallel_tool_use: true` inside the request's `tool_choice` field. Those working with the new Claude Sonnet 3.5 got a set of tools defined by Anthropic on October 22, 2024, which were named computer use tools.